Employees who had learned that Claude and similar tools could implement their ideas started trying it in real, complex apps, and non-engineers were among them. Signs that it worked led their company to start building infrastructure to make the process simple, a few months before Niklas Gustavsson recounted the story to Boris Cherny in an Office Hours interview. By Gustavsson's account, the outcome at Spotify was a very simple way to get going and build a prototype end to end, spanning the mobile apps and the backend.